The NIH/FDA protocol template in the clinical-trial-protocol skill, found in Anthropic's anthropics/healthcare GitHub repository, covers screening among its guidelines for writing eligibility criteria. The guidance applies only if participants require screening. In that case the protocol should distinguish between screening participants and enrolling participants, and its authors should determine whether screening procedures will be performed under a separate screening consent form.